`onMeetingStatus` is the Zoom Meeting SDK Web Client View event that reports the connection state of a meeting. Its callback receives `data.status`, a number with four meanings documented in the Zoom plugin's `zoom-meeting-sdk-web-client-view` skill: 1 is connecting, 2 is connected, 3 is disconnected and 4 is reconnecting. Like other Client View events, it is subscribed to on the `ZoomMtg` object.

```javascript
ZoomMtg.inMeetingServiceListener('onMeetingStatus', (data) => {
  // status: 1=connecting, 2=connected, 3=disconnected, 4=reconnecting
  console.log('Status:', data.status);
});
```